An amateur historian notices a pattern. Claude handles his questions about famous events well, but when he asks for the publications of a little-known local scholar, some titles turn out not to be real. He wants to know why the quality drops.

The cause lies in how AI assistants like Claude learn. They read huge amounts of text from the internet and become good at figuring out which words or ideas typically come next, somewhat like a phone suggesting the next word as someone types. This works well most of the time. On an obscure topic, such as specific papers by a relatively unknown researcher, there isn't enough information to draw from. The AI takes a guess, and sometimes the guess is wrong, an error called a hallucination. The historian should treat answers on obscure subjects with skepticism and confirm each title against a trusted source.